**The life of a skill or plugin in Claude Enterprise under CMEK**

A customer-managed encryption key (CMEK) is a key that a Claude Enterprise organization controls. Skills and plugins meet it at several stages, with different results.

*Storage.* In the Plugins API, every plugin version is encrypted with the organization's key. That includes the version's display name, description, version number, release notes, files, and list of components, such as its skills and commands.

*Installation.* No security scan takes place. The skill and plugin security scanning setting can't be turned on under CMEK. Code Review on pull requests and Claude Security (beta) are off too, the latter regardless of the organization's settings.

*Use in chat.* Skills and plugins that form part of chat content are under the organization's key. Skills supplied by connectors carry two exceptions, both of which arise only when an owner turns on skills from connectors. First, Anthropic caches each connector's list of skills under Anthropic's key; the list contains each skill's frontmatter, such as name and description, plus the paths, sizes, and hashes of its files. Second, when a user selects **Always allow** so that Claude can load such a skill, Anthropic saves that user's choice under Anthropic's key, together with the connector's ID and the skill's name and version.

*Reporting.* Admin analytics for skills and connectors omit usage in chat, including chat in the unified Claude experience, which brings chat and Cowork together. Custom connector names are hidden, and a placeholder replaces the names of custom skills and custom plugins. This applies in the claude.ai analytics dashboard and the Claude Enterprise Analytics API alike.